`auth: .apiKey("YOUR_API_KEY")` gives a `ClaudeLanguageModel` a Developer API key, which should be scoped to one workspace. In Claude for Foundation Models, the beta Swift package for Apple's OS 27 betas, this mode is strictly for development.

```swift
ClaudeLanguageModel(name: .sonnet5, auth: .apiKey("YOUR_API_KEY"))
```

A key inside a released app can be extracted by anyone, and requests made with it are billed to your account. Move to App Attest (`.appAttest`) or to a proxy on your own back end (`.proxied`) before release.